**Q: I've used Claude Code for a while and have a CLAUDE.md, some hooks and a few Skills. How do I sanity-check that all this is doing what I think?**

Anthropic's Claude Code curriculum suggests one Discernment check, a step for evaluating what Claude gives back, per level of setup. For everyday prompting at the Basic level, ask Claude what it assumed before you accept the diff. For a Middle-level capability built with a Skill, slash command or MCP, test it on a case it might get wrong. For Lasting-level configuration, meaning CLAUDE.md, hooks and subagents, audit it and ask whether Claude is using it the way you expect. In your setup, that means giving each Skill a hard case and auditing your CLAUDE.md and hooks.